# Does the Gamma Plugin Fit the Job? A Decision Guide

Gamma appears in the Claude marketplace on claude.com as a plugin that creates content with AI directly from Claude. The questions below match a task against what its listing says it offers.

**1. Is the output one of the four listed types?**
Gamma is described as making presentations, documents, social media posts and websites. A slide deck for a team meeting falls in the first group, and a written report falls in the second.

**2. Which language will the content use?**
The listing states that Gamma works in 60+ languages, so work is not confined to a single one.

**3. Does the voice or depth matter?**
Tone and detail level are both under the user's control, according to the listing. That bears on a choice such as a short overview versus a fuller treatment of the same subject.

**4. What file has to be delivered?**
The named export formats are PDF and PPTX. If a colleague asks for either of these, the listing says the export happens without the user leaving their workflow in Claude.

**5. Which tools does the plugin bring?**
Three tools are named in the listing, spelled exactly as follows:

- `generate`
- `get_themes`
- `get_folders`

A task that passes the first four questions sits within what Gamma's listing describes.